# Code review: a ported usage query

A teammate moved this Python SDK call from the legacy Usage and Cost API to the beta Usage and Cost Analytics API, expecting daily totals for two months.

```python
import anthropic

client = anthropic.Anthropic()

rows = client.beta.organization.analytics.usage.list(
    starting_at="2026-08-01T00:00:00Z",
    ending_at="2026-10-01T00:00:00Z",
    workspace_ids=["wrkspc_01JwQvzr7rXLA5AGx3HKfFUJ"],
    group_by=["model"],
    limit=61,
)
```

**Range too long.** The legacy API paged through any range, but this one allows 31 days at most per request. Send August and September separately. `starting_at` also has to be January 1, 2026 or later and no more than 456 days back.

**No daily split.** The old `bucket_width` fell back to `1d`. `time_bucket_width` has no fallback, so omitting it requests whole-range totals. Pass `time_bucket_width="1d"` and keep `ending_at`, which is mandatory once a width is set. Choosing `1m` would cap the span at 24 hours.

**`limit` misread.** The value 61 assumes one item per day. Here `limit` is rows per page, from 1 to 1,000 with a default of 20, and the SDK fetches later pages as you iterate.

**Parser needs rewriting.** There are no `results` lists or empty buckets anymore. Rows come ranked by `order_by`, carry their own `starting_at` and `ending_at`, and keep dimensions in `group` and metrics in `usage` (`cost` on the cost endpoint). A model with no usage on a day gets no row.

**Workspace ID unchecked.** A wrong workspace or API key ID used to produce an error. It now matches nothing, as does a misspelled `models[]` value. Each list holds up to 100 values.

The corrected September call:

```python
rows = client.beta.organization.analytics.usage.list(
    starting_at="2026-09-01T00:00:00Z",
    ending_at="2026-10-01T00:00:00Z",
    time_bucket_width="1d",
    workspace_ids=["wrkspc_01JwQvzr7rXLA5AGx3HKfFUJ"],
    group_by=["model"],
    limit=1000,
)
```